Some refusals from the Claude API have a credit token, depending on defined conditions. To redeem it, the developer sends a retry that satisfies the matching requirements, and the handling is documented per mode and per platform. What the token redeems is called fallback credit, and Claude Platform covers the process in its Fallback credit redemption reference.